No region was ever set in the Python helper that fetches identity tokens for a bowling league's newsletter writer on Lambda. The AWS client now claims that the token operation does not exist, so the function cannot start its Claude API sign-in through Workload Identity Federation (WIF), the exchange of an AWS-signed token for an Anthropic access token.

`GetWebIdentityToken`, the AWS Security Token Service (STS) call behind this sign-in, is offered only on regional STS endpoints. The fix is to pin the client to a region such as `us-east-1`:

```python
import boto3

sts = boto3.client("sts", region_name="us-east-1")
```

A second condition deserves a check at the same time. The AWS SDK version installed in the workload has to include this API, so the developer should confirm that the deployed boto3 offers `get_web_identity_token`.